**How Claude Duet Works**

Claude Duet is an app from Anthropic in which Claude acts as a proactive agent: it raises matters that need attention, completes assigned tasks, and keeps working when the user steps away. Anthropic designed it around Claude Opus 5.5. Four design choices shape how the app behaves day to day.

The first is inherited context. Memory, skills, and connected apps carry over from the user's existing Claude account, so setup requires minimal work.

The second is the style of conversation. Claude Duet comes to the user first, and the user can message it by typing or by voice. Everything happens in one ongoing thread, which means a quick reply and a weeklong project begin in the same place.

The third is independent execution. Claude Duet has a virtual machine with its own browser, so the user's laptop or phone does not need to be on. A short message describing the task is enough for it to work out which apps to use and what steps to take in the background. When the task is complete or needs review, the user receives a notification.

The fourth is periodic monitoring. Connected accounts are checked every few hours and not continuously, because nonstop checking would use up the plan's limits much faster. Users can tell Claude Duet what they want to hear about and how often. In its article introducing the app, Anthropic said it was continuing to test Claude Duet's judgment about when to send a message and would keep tuning that judgment based on what testers report.